Kwame, who owns a bicycle repair shop, took scattered notes during an AI course and now wants to review before the test at the end. He has pages of scribbles and no idea which ones matter.

The final quiz of AI Fluency for Small Businesses, the Claude Academy course that he is taking, revisits three areas, so he can sort his notes into three piles. The first is the 4D Framework, the framework used in the course, together with its loops. The second is how the course applies the framework and its loops to research, business data and everyday workflows. The third is the course's guidance on AI use policies. The quiz covers this ground in 7 questions, is listed at 5 minutes, and requires 80% or higher to pass.